**An agent with nothing to host**

The two-person staff of a grant-writing nonprofit has one part-time programmer and no one to look after servers. They want an assistant that works through multi-step funding research, and the programmer's laptop script stops whenever the lid closes.

Claude Managed Agents is the path that fits. Among the three ways to build with Claude, it hands the most to Anthropic, which hosts three things for the developer: the agent loop (the cycle that calls the model and acts on its tool requests), tool execution, and the runtime where it all happens.

The three paths trade control against offloading. The Messages API would give the programmer the most control but require writing the loop and running tools and infrastructure. The Claude Agent SDK would supply the loop and tool execution, but still in a process the nonprofit operates.